**Q: I'd always read "Suggestion accept rate" as how often my developers click approve on Claude Code's edits. Is that right?**

Only partly. In the Claude Console's Claude Code dashboard for API customers, **Suggestion accept rate** is the percentage of permission decisions for the Edit, Write, and NotebookEdit tools that ended in approval. Those approvals aren't limited to a person clicking yes: approvals granted by a permission mode, a rule, or a hook are included too.

If your team has Claude Code approve edits through a mode, rule, or hook, those approvals feed into the rate alongside manual ones, so it can't be read purely as human acceptance.